**Q: I came across something called the Common Room plugin for Claude. What is it for, and did Anthropic build it?**

The Common Room plugin is partner-built. It lives in Anthropic's knowledge-work-plugins repository on GitHub, in the folder `partner-built/common-room`. Its purpose is to give Claude go-to-market (GTM) workflows powered by Common Room. Those workflows are account research, contact research, call prep and follow-up, personalized outreach, prospecting, account and champion watchlists, contact actions, manager reporting, ROI attribution and weekly briefings. A sales rep can use it to research a company or get ready for a call, and a manager can use it to review team activity. Plugins in the knowledge-work-plugins repository are built for Claude Cowork and are also compatible with Claude Code.